You may know a Claude Tag Bundle, a named set of access for Claude in Slack, by its display name, such as Support tools, while API calls expect an ID that starts with `capp_`. Looping over the organization's Bundles in Python connects the two, and the iteration retrieves further pages by itself when needed:

```python
client = anthropic.Anthropic()

for bundle in client.beta.organization.claude_tag.bundles.list():
    if bundle.display_name == "Support tools":
        print(bundle.id)
```

The method is `client.beta.organization.claude_tag.bundles.list()`, part of the beta Claude Tag API for Claude Enterprise organizations only.